**Writing the same block twice for a Mac system folder**

Omar administers a team's MacBooks and wants Claude Code to stay out of system configuration. On macOS, `/etc` resolves to `/private/etc`, so he has kept two deny rules, one for each spelling of the location.

In Claude Code v2.1.268 and later, one rule is enough:

```text
Read(//etc/**)
```

On macOS and Linux, a deny or ask rule written through a symlinked directory also applies at the directory's real location, provided the pattern starts with `//` (filesystem root), `~/` (home directory), or `/` (relative to the settings source). The rule above therefore blocks `/private/etc/hosts` too.

Before v2.1.268, such a rule didn't apply to a path given by its real location. Omar should keep his second rule, `Read(//private/etc/**)`, on any machine still running an earlier version.